`GetShareCanvas()` called on the `IZoomVideoSDKUser` object is flagged as a common mistake by the Zoom plugin's Windows Video SDK guide. It doesn't give access to the active share stream, so it won't work for remote screen shares, and the subscription may fail or show nothing:

```cpp
// WRONG - This won't work for remote screen shares!
IZoomVideoSDKUser* sharingUser = ...;
IZoomVideoSDKCanvas* shareCanvas = sharingUser->GetShareCanvas();
shareCanvas->subscribeWithView(hwnd, aspect);  // May fail or show nothing!
```

The guide says the app must use the `IZoomVideoSDKShareAction*` provided in the callback instead.